**I assumed the dataroom-watcher agent in the Corporate Counsel Plugin checks the data room every day. Is that right?**

No, its default cadence is weekly. The dataroom-watcher agent belongs to the M&A module of Anthropic's Corporate Counsel Plugin (`corporate-legal`, in the claude-for-legal repository), and it runs on a schedule rather than waiting for you to invoke it. It does three things. It watches the VDR, the virtual data room that holds the deal documents, for new document uploads. It flags any uploads that match high-priority categories. It also runs closing checklist status, the checklist being the plugin's view of what is blocking the closing and what lies on the critical path.